# Design note: how Claude Code declares, records and stores plugin marketplaces

A marketplace is the listing that Claude Code installs plugins from. Settings declare it, a record notes that it was fetched, and its files may or may not be copied.

**Declaration.** The `extraKnownMarketplaces` setting names marketplaces that should exist. When a project enables a plugin whose marketplace you don't have, add the marketplace first and install afterward. That setting in the project's `.claude/settings.json` gives the source, and the maintainer is the other place to get it.

Declarations in a directory passed with `--add-dir` are gated by trust in v2.1.319 or later. Claude Code ignores that directory's `extraKnownMarketplaces` until trust is saved, and in an interactive terminal session it ignores `enabledPlugins` entries of `true` there as well. Replying to the `--add-dir` prompt doesn't count as saving trust.

**Records.** These live under the plugins root, `~/.claude/plugins` by default. Fetched marketplaces go in `known_marketplaces.json`, except those hosted on claude.ai, which go in `known_marketplaces_claudeai.json`. Installed plugins go in `installed_plugins.json`. A plugin flagged as removed because its marketplace delisted it is listed in `flagged-plugins.json`. From v2.1.324, `mcpb/` holds files extracted from the MCP bundles that plugins declare.

**Storage.** GitHub, other Git hosts and URLs produce a clone or download in `marketplaces/<name>/`. A local `file` or `directory` source produces none, and its recorded `installLocation` is the path you gave.

**Effect on loading.** A project-enabled plugin listed by a relative path in a marketplace added from a local path needs no install and no command; it loads when the session starts. A plugin in a seed directory also leaves you nothing to run.